`axt-verify events FILE` takes events already in your hands, such as an export or an auditor's sample, and proves that each is still committed in the Access Transparency transparency log (beta) under the current checkpoint, the log's latest signed commitment. It leaves the state file untouched and does not read the Activity Feed. Its sibling, `axt-verify checkpoint`, skips events altogether and carries out just the checkpoint verification and the append-only proof.